**A symlink, a URL and an absolute path in `ref`**

Say three eval records hold `ref` values: one names a symlink, one is a web address, one starts at the filesystem root. A hand-written page for a `claude-api` skill eval or hillclimb reads none of them, inlines none and links none, and a value containing `..` would fare the same. Paths taken from data, ids included, are themselves data. What qualifies is a regular file that resolves within the flow directory (the run's folder), or within the inputs' own directory on an inputs review page.